**Decision guide: which Zoom OAuth scopes to request**

A scope names a permission that a Zoom OAuth app asks for. The REST API authentication guide in the Zoom plugin (`partner-built/zoom-plugin` in Anthropic's knowledge-work-plugins repository) groups scopes into common scopes and admin scopes.

First, decide what kind of data the app handles and whether it only reads that data or also changes it.

- For user profiles, `user:read` reads the profile and `user:write` updates it.
- For meetings, `meeting:read` reads meeting data and `meeting:write` creates or updates meetings.
- For recordings, `recording:read` gives access to them and `recording:write` manages them.
- For Zoom Phone, `phone:read` reads its data and `phone:write` manages it.

Second, check whether a feature needs one of the admin scopes, which end in `:admin`. The guide lists four: `user:read:admin` reads all users, `user:write:admin` manages all users, `meeting:read:admin` reads all meetings, and `account:read:admin` reads account settings.

Third, remove anything that no current feature uses. The guide tells developers to request only the scopes they need and gives two reasons: more scopes create more user friction, and fewer scopes give a better chance of approval. New scopes should be added incrementally as features grow.

As an illustration, an app that lists and schedules meetings would ask for `meeting:read` and `meeting:write`. It would add `recording:read` later, once it gains a feature that shows recordings, and it would request `meeting:read:admin` only for a feature that reads all meetings.